**Empty repository lists don't prove that a Bundle grants no write access**

Both lists can come back empty while a Claude Tag Bundle still grants write access. That can be access to repositories of a personal account, or access through a GitHub Enterprise host on a port other than 443 or one that is set up twice. The Bundle retains it even after an API request clears both lists, and the place to change it is claude.ai. In the beta, Enterprise-only Claude Tag API, the read that leaves this access out is Get Bundle Repositories.